**A 400 message that sounds broader than the rule behind it**

```text
Environment env_... is a self-hosted environment. `resources` are not supported with self-hosted environments.
```

Read literally, this Claude Managed Agents (beta) error seems to exclude all session resources, and it never identifies which type caused the rejection. The API returns it with status 400 when a session on a self-hosted environment includes a `file` or `github_repository` resource. One type is accepted in self-hosted sandboxes, and that type is `memory_store`.